**Adjusting a TRES rollup rule beyond its required fields**

When a TRES Finance rollup rule needs more than wallet, asset, platform, direction and fees, further settings are available. Sender and recipient are covered by `senderIdentifier`, `recipientIdentifier`, `originalSenderPrefix` and `originalRecipientPrefix`. Amount bounds use `minAmount` and `maxAmount`, and `methodIds` takes a list. Both `excludeFiat` and `excludeInternal` default to false. `subtxType` accepts a FinancialAction value, `cutoffTime` is written as "HH:MM", and `bufferInDays` and `rollupInternalTransfersOnly` complete the set.

```json
"subtxType": "REWARD"
```

All are optional RollupRule fields with safe defaults; the tres-rollup-rules skill for Claude Code advises adding them only where necessary.